**We keep hitting `tool_schema_changed` and `tool_set_changed` in long Claude Fable 5.1 sessions on the Claude API. How should the harness manage tools so these stop?**

Both are prefix breaks under preserved thinking: the tools ahead of a replayed `thinking` block no longer match, which invalidates every block produced before the change. `tool_schema_changed` covers an edited definition, description edits included, and `tool_set_changed` covers a plain tool being added or removed. Two habits address them. First, freeze each tool's text when the conversation starts and keep it unchanged until the conversation ends. Second, when the available tools must vary, add or withdraw them by reference. Reordering the list needs no fix, because order does not break the check.